# A letter to the engineer taking over our Claude Managed Agents deployment

Welcome. Before you change any limits, here is how our spending is contained and where it comes from.

Two caps exist, and people mix them up. `max_tokens` restricts the length of one response. The session budget restricts what one Claude Managed Agents session may spend. We set each in its own place, and the workspace spend limit stands behind them as the last backstop.

The session budget is a dollar cap on a session's list cost, and the platform builds that cost from tokens, web searches, and session running time. Watch the unit: the amount is in cents, so "500" gives a session $5. The platform does the enforcing, as a hard stop, and budgets work on any model with a list price. Our deployment applies the same budget to each session it starts, so read the number as a per-session figure. A session that reaches the cap, or goes a fraction over, pauses and reports `stop_reason: budget_reached`. It resumes once you raise the budget.

If sessions start pausing more often than you like, look at how much the agent writes. We run Claude Sonnet 5.5, where output tokens cost five times input tokens; the ratio is the same on Claude Haiku 5.5, Claude Opus 5.5, Claude Fable 5.2, and Claude Fable 5.1. In an agent loop, each token the model produces is also fed back as input on all later turns, so a wordy early reply keeps costing money until the session ends. When you edit the prompt, ask for what the reader will use and drop formats that only look complete.